The MCP connector, in beta on Claude Platform, gives a developer control over which tools of a remote Model Context Protocol (MCP) server are active in a Messages API request. It can enable every tool on the server, allowlist specific tools, or denylist unwanted ones. It also supports per-tool configuration, where an individual tool receives custom settings. In the toolset below, `configs` holds settings for one tool:

```json
{
  "type": "mcp_toolset",
  "mcp_server_name": "example-mcp",
  "configs": {
    "specific_tool_name": {"enabled": true, "defer_loading": true}
  }
}
```